Correcting Claude during a Claude Code session can carry over to later sessions without you editing any instruction file. Claude records what it learns, including your preferences, the fixes you point out, and facts about the project that aren't visible in the code. These notes belong to a single repository, and all of its worktrees share them. The feature is called auto memory, and subagents are able to keep a version of their own.